Marcus teaches a weekend coding workshop and wants students to read how he refactored a small app with Claude Code. Early in that session, Claude looked through the add-ons he has installed, one of them named after a side project he hasn't announced. He wonders whether students would notice.

They could. A shared Claude Code cloud or Remote Control session reveals the sharer's setup. Recipients see the names of connectors Claude used. They also see the names and descriptions of any connectors, skills and plugins Claude looked up during the session.

To find out what is exposed, Marcus can switch the session to the **Verbose** view on claude.ai or in Claude Desktop, which expands tool calls, and read where Claude looked those items up. If a name or description shouldn't reach students, he keeps the session **Private**.